Oluwaseun administers an app that customers set up through a dashboard. It will receive event POSTs from MCP servers, but answering a live challenge request each time someone subscribes fits poorly with how the app is built.

The MCP Events Extension (SEP-3415, created 2026-10-05, status Final) anticipates receivers like this. Endpoint verification, which confirms that a callback URL consents to deliveries, is mandatory before webhook delivery is activated, so Oluwaseun cannot skip it. The runtime consent handshake is not the only route, though. The proposal also offers three other verification paths: allowlist, out-of-band and well-known.

These paths cover receivers for which a runtime handshake is awkward. The examples SEP-3415 gives are dashboard-registered apps, such as this one, and gateways that can prove control of their origin.